**Q: Finance wants a notification whenever a Claude API call fails for money reasons. I figured watching for 402 covers it. Does it?**

Only partly. The Claude API splits money-related failures across two status codes:

- **402 `billing_error`** is returned for a billing or payment problem.
- **429 `rate_limit_error`** is returned when a monthly spend cap is the cause.

A watcher on 402 alone would miss the spend cap entirely. The complication is that 429 is also the code for sending too many requests, which is an ordinary, retryable condition that finance doesn't need to hear about. The spend-cap variety is different: like the 402, it is not retryable. Route both of those cases to a person and keep them out of any automatic retry loop.